Hannah leads engineering onboarding at a Claude Enterprise organization and wants a per-course summary of who is taking which Claude Academy class. Her first draft groups records by course name, and she wonders what to do when a name is missing.

Each enrollment from the beta List Academy Enrollments endpoint of the Claude API (`GET /v1/organizations/academy/enrollments`) identifies its course in two ways:

```json
"course_id": "acco_tk9do23ky8ac",
"course_title": "Claude Code 101"
```

`course_id` is the course's ID and carries the `acco_` prefix. `course_title` is the current title in English, and it is null when the course is no longer offered to the organization. Hannah can group by `course_id` and show `course_title` as the label.

She needs an Admin API key with the `read:academy` scope. The endpoint is unavailable to Claude Platform (Claude Console) organizations and to organizations with HIPAA readiness enabled.